Token costs 4x lower and accuracy up to 5x higher when reading documents: these two numbers appear in a Claude marketplace listing for a plugin that connects Claude to a document parsing service. The listing presents them as evidence that the service helps users reach the Pareto frontier in cost and accuracy. Both figures are claims made by the listing for LlamaParse.